# Troubleshooting: a Claude Team plan charge is not what you expected

**The amount charged is higher than the "Projected total."**
Your organization's Billing page shows a "Projected total" that leaves taxes out. Compare it with the pre-tax amount.

**A charge appeared in the middle of the month.**
Check whether someone added members or upgraded seats. Those changes are billed right away, prorated for the days left in the billing period. In Anthropic's monthly billing example (US prices, taxes excluded), five Standard seats are upgraded to Premium seats on January 15, with 16 days left in the month. The payment method is charged that day for ($100 × 5 seats × 16 days) ÷ 31 days, which comes to $258.06 and covers the upgrades for January.

**Members were removed mid-cycle, but no money came back.**
This is expected. A Team plan on monthly billing is charged for however many seats it holds when each billing cycle begins. Removing people partway through a cycle frees their seats so that you can assign them to other team members.

**The bill includes more than seat costs.**
Find out whether usage credits are enabled for your organization. When they are, the bill may contain charges for usage that goes beyond seat limits.

**You suspect the monthly API credits caused the extra charge.**
They are a different thing from usage credits. Claude Max, Ultra and Team plans each come with monthly credits for the Claude API, and that API usage is never charged to the Claude plan.